Three complaints reach Lucía, who runs a grocery ordering tool server. One customer's cart empties between items, another sees a single cart across all open chats, and a third lost everything on reopening the app.

Her server keeps the cart in the Model Context Protocol (MCP) session, and SEP-2567 (created 2026-03-11, Final) describes all three outcomes. With a client that opens a session per tool call, the state is destroyed before the next call. With a client that opens one per app launch, it is shared across every conversation in the window and lost on restart. With any client that does not resume sessions, it is gone when the app restarts.

The proposal removes sessions in favor of explicit state handles:

```
create_basket()            # returns basket_id
add_item(basket_id, ...)
```

The model carries `basket_id` from call to call and can pass it to a new conversation.